`UpdateComplianceSettings` and `ListComplianceActivities` are the IAM permissions behind reading Access Transparency events, Anthropic's records of staff viewing covered content, on Claude Platform on AWS. The first allows switching the **Compliance API** toggle, and the second allows reading the Activity Feed. Both are included in the `AnthropicFullAccess` policy. To reach the toggle, sign in to the Claude Console from the AWS Console with the Admin role and open the Compliance page at https://platform.claude.com/data-controls/compliance.